**Pacing flagged message reads on AWS and Google Cloud**

An integration that reads many flagged messages through the Safety Cases API should stay within the rate limit for those requests, called message reads, if it runs on Claude Models on Google Cloud (Anthropic managed) or Claude Platform on AWS. For any Safety Cases API request, on any platform, sending it again later is the right response to two errors: 503 and 429.